**Q: If I gave Hebbia 700 rows instead of 10, I'd expect it to take about 70 times longer. True?**

Not according to Hebbia. Its platform, which integrates Claude, handles massive document sets in parallel. Product Manager Divya Mehta summed up the result in Hebbia's Claude customer case study: "running 700 rows is actually not that different than running 10." The case study credits that outcome to the parallel processing. It also says speed is paramount for Hebbia's customers and that the company is constantly innovating to deliver faster results.